**Q: Claude API error says my org or Workspace "must have data retention enabled." What triggers this?**

The trigger is a request to a Covered Model from a Workspace that has data retention off. Covered Models, such as Claude Fable 5.1, require 30-day data retention, and the Claude API answers such a request with an error like this one:

```
In order to access this model, your organization or Workspace must have data retention enabled.
```

In an organization on zero data retention, the fix is for an Admin, Owner, or Primary Owner to turn on 30-day retention in the Claude Console for the Workspace that sends the requests, which must be a Workspace other than the default one. Afterward, requests from that Workspace's API keys succeed, provided the organization already has access to the model.